# Design note: keeping records of tunnel CA certificates

**Goal.** Our tooling registers certificate authority (CA) certificates on tunnels through Create Tunnel Certificate in the Claude API (`POST /v1/tunnels/{tunnel_id}/certificates`). We want a local record of each registration. The endpoint belongs to the Tunnels API, which is in research preview, needs the `anthropic-beta: mcp-tunnels-2026-06-22` header, and may change without a deprecation period.

**What we store.** Each call returns a `BetaTunnelCertificate` object with the fields `type`, `id`, `archived_at`, `created_at`, `expires_at`, `fingerprint` and `tunnel_id`. We keep every field except `type`, whose value never varies from `"tunnel_certificate"`.

**Keys.** The record's primary key is `id`, the certificate's unique identifier, recognizable by its `tcrt_` prefix. Records are grouped by `tunnel_id`, the ID of the tunnel on which the certificate is registered. A tunnel ID is a string shaped like `tnl_...` and is also the value that goes in the request path, so the two prefixes make swapped identifiers easy to notice.

**Matching local files.** To tie a record to a certificate file, we compute SHA-256 over the certificate's DER encoding, format the result as lowercase hex, and compare it with `fingerprint`, which is defined that way.

**Dates.** `created_at` is an RFC 3339 datetime string for the moment of registration. `expires_at` uses the same format but must be a nullable column, since `null` means that the certificate does not expire. Expiry reminders skip those rows.

**Capacity.** A tunnel holds two non-archived certificates at most. Before registering another, the tool counts that tunnel's certificates whose `archived_at` is null.